# Worked Example: Inspecting Trace Export Settings on Google Cloud (Anthropic Managed)

An engineer uses Claude through Google Cloud (Anthropic managed) and wants to know how one telemetry destination is set up to export traces. She sets `ANTHROPIC_GOOGLE_CLOUD_PROJECT` and `DESTINATION_ID`, then runs:

```bash
curl https://claude.googleapis.com/v1/projects/$ANTHROPIC_GOOGLE_CLOUD_PROJECT/locations/global/claudeOrganization/invoke/v1/organizations/telemetry_destinations/$DESTINATION_ID \
    -H 'anthropic-version: 2026-10-21' \
    -H "Authorization: Bearer $(gcloud auth application-default print-access-token)"
```

The URL has two parts. The prefix names her project, the `global` location, and `claudeOrganization/invoke`. The endpoint path, `/v1/organizations/telemetry_destinations/$DESTINATION_ID`, follows it. The gcloud command prints the access token that becomes the bearer credential.

**What comes back.** The endpoint returns a `TelemetryDestination` object. It describes an OpenTelemetry destination: the OTLP/HTTP endpoint, the headers sent on each delivery, the content of the exported spans, and the workspaces covered. The example 200 response has these top-level fields:

- **Identity:** `id`, `display_name`, and `type`, whose value is `"telemetry_destination"`.
- **Timestamps:** `created_at` and `updated_at`.
- **Configuration:** `endpoint_url`, `header_names`, `traces`, and `workspaces`.
- **Status:** `state` and `delivery_health`.

**Answering her question.** The trace settings are in the top-level `traces` object, shown here with example values:

```json
{
  "traces": {
    "content_mode": "metadata_only",
    "enabled": true,
    "endpoint_url": "endpoint_url",
    "max_content_bytes": 0
  }
}
```

She reads the boolean `enabled`, then `content_mode`, which is `"metadata_only"` in this example, and then the number in `max_content_bytes`. The name `endpoint_url` occurs both inside `traces` and at the top level of the object, so she records the two values separately in her notes.